**Streaming a reply and also getting the assembled message (TypeScript)**

An application may want Claude's output as it arrives and the complete message afterward, without stitching the stream events together by hand. The Anthropic TypeScript SDK covers this with one object that fires events, can be iterated asynchronously, and gathers the events into a shape that is easy to reason about. The object is a `MessageStream`, and the call that produces it is `anthropic.messages.stream({ … }, options?)`.

```ts
import Anthropic from '@anthropic-ai/sdk';

const anthropic = new Anthropic();

const stream = anthropic.messages.stream({
  model: 'claude-sonnet-5-6',
  max_tokens: 1024,
  messages: [{ role: 'user', content: 'Describe a lighthouse.' }],
});

stream.on('text', (textDelta) => console.log(textDelta));
console.log(await stream.finalText());
```